**I saw Headless Toolkit mentioned alongside Claudeforce. I take it that's just for Salesforce's internal teams, and only for automated agents?**

Neither limit matches how Anthropic's Salesforce case study, originally published Oct 26 2026, describes it. Headless Toolkit exposes the full capabilities of the Salesforce platform so that humans and agents can build, act, and deliver experiences on any surface. Claudeforce, the August 2026 deepening of the Salesforce and Anthropic partnership that brings Salesforce's data, workflows, business logic, and governance directly into Claude, positions Claude as the preferred model for third-party AI experiences built on Headless Toolkit. The description covers third-party experiences, and it names humans as well as agents.